`session.status_idle` is the event in a Claude Managed Agents session stream that closes a turn which a safety classifier refused: the turn ends and the session becomes idle. Two fields on the event can report the refusal, `stop_details.type` and `stop_reason.type`. One match on `"refusal"` is enough, and the two fields don't need to agree. Streaming refusals in Managed Agents are always on, and they are in beta for all models on the Claude API and Claude Platform on AWS.